**Getting automatic review back in two steps**

Aiko, who builds lab-reporting tools in Python, briefly moved her agent to another model for one subtask. Since then it has been asking for approvals, and she wants the classifier to screen commands again in the same session.

Her Claude Agent SDK session fell from auto mode (`auto`), where a classifier model reviews actions before they run, to `default` mode because auto mode doesn't support the model she chose. That fallback requires Claude Code v2.1.299 or later. Returning takes two steps in a fixed order:

1. Switch to a model that auto mode supports, for example with `set_model()` in Python or `setModel()` in TypeScript.
2. Call `set_permission_mode("auto")` in Python or `setPermissionMode("auto")` in TypeScript.

The order matters because the second call fails while the unsupported model is active. Both steps are needed, since changing the model alone leaves the session in `default` mode.